Ask Aya, the AI support tool that the National Domestic Workers Alliance (NDWA) built on Claude, operates within guardrails, meaning limits on which questions the tool takes on itself. Laura Liibbe, NDWA's senior director of product, said in a Q&A with Anthropic that guardrails are one of the biggest topics the product side discusses with NDWA's worker council. She framed the question this way: "what can we address with really solid information, and where does it need to be a human?"